**Avoiding a lost scope and a lost beta in the `ant` CLI**

Two things can go wrong when creating a credential for workload authorization grants (beta) from the command line in self-hosted Claude Managed Agents. A `scope` passed on standard input disappears silently in some `ant` releases. Separately, setting a beta overwrites the default one instead of adding to it. The remedies are the `--auth` flag and a `--beta` value naming both betas:

```bash
ant beta:vaults:credentials create --vault-id <vault_id> --display-name Tickets \
  --beta managed-agents-2026-04-01,self-hosted-2026-12-01 \
  --auth '{type: wag, mcp_server_url: "https://mcp.example.com/tickets", scope: "tickets:read"}'
```